# One agent definition, read field by field

The JSON below is a CreateAgent body for Claude Managed Agents, a beta feature whose endpoints need `anthropic-beta: managed-agents-2026-04-01`. It defines an agent that reports on GitHub issues.

```json
{
  "name": "issue-reporter",
  "model": { "id": "claude-opus-5-6" },
  "tools": [
    {
      "type": "agent_toolset_20260401",
      "default_config": { "permission_policy": { "type": "auto" } },
      "configs": [{ "name": "web_search", "enabled": false }]
    }
  ],
  "skills": [
    { "type": "anthropic", "skill_id": "xlsx" },
    { "type": "custom", "skill_id": "skill_abc123", "version": "1" }
  ],
  "mcp_servers": [
    { "type": "url", "name": "github", "url": "https://api.githubcopilot.com/mcp/" }
  ]
}
```

**`name` and `model`.** Delete everything else and the request still has all its required fields. The name takes 1-256 characters. The model appears as an object, which leaves room for optional `speed`, `effort` and `inference_geo`; the bare string `"claude-opus-5-6"` is also valid.

**`tools`.** One toolset entry occupies one of 256 available slots. Its `default_config` sets a default, here a `permission_policy` of type `auto`. Its `configs` list addresses tools by name, and this one turns off `web_search`. Adding `{"name": "web_fetch", "enabled": false}` would turn off that tool too.

**`skills`.** Two kinds share this top-level array. An Anthropic skill uses `"type": "anthropic"` with an ID such as `xlsx`. A custom skill uses `"type": "custom"`, shown with its `skill_id` and a `version`. The ceiling is 500 entries.

**`mcp_servers`.** The entry gives the server's type, name and URL. An agent can declare up to 20 servers, each under a unique name. No credential appears in this entry. Vault credentials for MCP auth and environment variables join at session creation, through an optional field such as `"vault_ids": ["vlt_abc123"]` in the CreateSession body.